Knitting patterns run long, and a craft app that has Claude write them into a `store_pattern` tool leaves makers looking at an empty card. Its developer wants rows of instructions to show up progressively. She drafts a changelog entry for the change, including the line "zero data retention: yes."

What she needs on Claude Platform is fine-grained tool streaming. Adding `eager_input_streaming: true` to the tool and streaming the request makes the input arrive as Claude generates it, unbuffered and unvalidated, so her client must tolerate partial or invalid JSON.

Her changelog line overstates one thing. On `/v1/messages`, the feature's eligibility for zero data retention (ZDR) is conditional, because restrictions apply to Covered Models. An accurate entry reads "ZDR: Eligible (restrictions apply to Covered Models)." The HIPAA status, listed separately, is Eligible.